Deciding that a Claude Managed Agents session (beta) has completed a task with dynamic workflow runs takes more than seeing it go idle. The client checks that its set of open run IDs is empty and that the idle's stop reason is `"end_turn"`. Both must hold at the same `session.status_idle` event. In TypeScript, with the stream loop labeled `loop`, the test is `if (openRuns.size === 0 && event.stop_reason.type === "end_turn") break loop;`. Its Python counterpart is `if not open_runs and event.stop_reason.type == "end_turn": break`.